Breaking down Claude usage or cost by dimension, and narrowing it with filters, is possible through endpoints on Claude Platform. A dashboard built on them must send the beta header, use the credentials documented for its organization type and platform, and keep requests inside the date-range and time-bucket limits. These endpoints make up the Usage and Cost Analytics API. If the dashboard was first written against the legacy reports, the published migration table shows how they correspond.